A news aggregator has used its own AWS KMS key with Claude for months, and the key protects data from its summarization workspace. The team now wants to keep other workspaces off that key. A developer swaps in the workspace-limited policy statement and is about to save.

The policy isn't complete yet. For customer-managed encryption keys (CMEK) on Claude Platform, limiting a key to specific workspaces means replacing the `AllowAnthropicCMEKCrypto` statement with a version that lists the Anthropic organization ID and the compartment ID (the workspace's identifier in the policy) of every workspace using the key. A key that already protects data needs one more statement in the key policy on top of that replacement. The aggregator's key falls into this case, so the developer gets that additional statement from Anthropic's CMEK documentation and includes it in the JSON before saving.